`resultType` is a field that Model Context Protocol (MCP) proposal SEP-2322 (created 2026-02-03) adds to the common `Result` interface. Multi Round-Trip Requests make the response to a method such as `tools/call` polymorphic, so the client should parse `resultType` to determine which kind of result the message contains. When the field is not provided, the client should assume `"complete"`, for backwards compatibility.

```typescript
export interface Result {
  _meta?: MetaObject;
  resultType: ResultType;
  [key: string]: unknown;
}
```